Bufo is a frog character that ships as an example character pack in Anthropic's claude-desktop-buddy repository on GitHub. The pack lives in the `characters/bufo` folder. It is made for the repository's example device, a desk pet built on ESP32 that sleeps when nothing is happening, wakes when sessions start, and lets its owner approve or deny Claude's permission prompts from the hardware itself.